Updating `multiagent` on the coordinator agent is the way to change its roster in Claude Managed Agents (beta). The roster is the list of agents the coordinator can delegate to, and the change takes two steps in a fixed order. First, update the coordinator so that its top-level `multiagent` field holds the new roster. Second, start a session that references that coordinator. The roster is not supplied on `sessions.create()`.